**What hosts should I ask our server admin to allow?**

*My agent clones a repo and talks to an MCP server that uses OAuth. Ops runs our self-hosted Claude Managed Agents server, and I'd like to file one ticket instead of three.*

List these hosts in the ticket:

1. **The MCP server's host**, for the server's allowlist for MCP servers.
2. **The token endpoint's host**, added as well, because you use OAuth credentials.
3. **The Git host**, which is allowed in the server's settings.

A fourth may apply. If your agent is based on the example agent in the hosted guide to accessing GitHub, it also needs `api.githubcopilot.com` on the allowlist for MCP servers. Allowing the Git host alone doesn't cover that entry.